`sessions.events.list(session.id)` reads back the events of a Claude Managed Agents session, and it is the way to see events seeded at creation. Events supplied through the `initial_events` array receive server-assigned IDs, but the create response does not echo them. Code that needs those IDs makes this follow-up call, shown here in the Python SDK:

```python
events = client.beta.sessions.events.list(session.id)
```